`.claude/hillclimb/<flow>/` is the directory where an eval built with the `/claude-api build-eval` workflow of the claude-api skill keeps its artifacts, with `<flow>` naming the flow under evaluation. Transcripts of the eval runs are stored in `traces/` under that directory. It does not necessarily hold the whole eval, because the runner (the script that runs the app on each input) and the input files may sit elsewhere in the codebase.